A bookkeeper is curious about letting Claude look at payment data but hesitates, wondering whether she can take the access back if she changes her mind next month. Anthropic's October 31, 2025 article on the Model Context Protocol (MCP) addresses this. Applications connect to Claude through MCP servers, known in Claude as Connectors, and Stripe is one that handles payment data. Each server requests specific permissions to allow Claude to access it. She can approve or deny that access when asked, and she can revoke permissions at any time afterward. So if she adds the Stripe connector, she decides which requested access to grant, and a decision to stop later requires only revoking what she approved.